**The team feedback routine for an Agent Skill**

Team feedback addresses gaps in the usage patterns of an Agent Skill's own author. The routine is short. Share the Skill with teammates and observe how they use it. Ask them: "Does the Skill activate when expected? Are instructions clear? What's missing?" Then incorporate their answers into the Skill so that it covers what the author's personal usage did not reveal.